Last week a scheduled re-run of Hana's demo agent finished without errors yet skipped a case, and nobody on her QA team noticed.

The Claude Cookbook fraud-review notebook for Claude Managed Agents and MongoDB Atlas guards against this with self-check asserts after reading decisions back. All five lanes, or case categories, must be decided; there must be one decision per pending transaction; and at least one `escalated_to_human` event must exist. With `AUTO_APPROVE`, where code stands in for the human reviewer, the seeded override on `txn-review-struct` must also appear. An interactive run may legitimately show zero overrides.

In this Python code, `coll` is the transactions collection, `decisions` and `audits` are the run's records, `PENDING` lists the flagged IDs, and `overrides` holds escalations where the human verdict differed.

```python
decided_lanes = {coll.find_one({"transaction_id": d["transaction_id"]})["lane"] for d in decisions}
assert decided_lanes == {"clean_approve", "clear_reject", "high_value", "ring", "structuring"}
assert len(decisions) == len(PENDING)
assert sum(1 for a in audits if a["event_type"] == "escalated_to_human") >= 1
if AUTO_APPROVE:
    assert overrides, "AUTO_APPROVE run should show the seeded override on txn-review-struct"
```